# Briefing: Control Inventories and ISO 27001 in the Operations Plugin

**What it is.** `compliance-tracking` is a skill of the Operations plugin, stored at `operations/skills/compliance-tracking/SKILL.md` in Anthropic's GitHub repository anthropics/knowledge-work-plugins. It directs Claude toward three jobs: tracking compliance requirements, getting ready for audits and keeping up regulatory readiness. The plugin is installed with two commands:

```bash
claude plugin marketplace add anthropics/knowledge-work-plugins
claude plugin install operations@knowledge-work-plugins
```

**What it says about ISO 27001.** The skill characterizes this framework as one focused on information security. It lists three key requirements, namely risk assessment, security controls and continuous improvement.

**How controls are tracked.** A control is a measure taken to meet a requirement, and the skill keeps controls in a component called the control inventory. The inventory has three tasks. It links controls to the requirements of a framework, it documents the owner and the evidence for each control, and it follows control effectiveness. With ISO 27001 as the framework, the first task means mapping controls to requirements such as risk assessment and security controls.

**What Claude delivers.** The skill's output instruction reads: "Produce compliance status dashboards, gap analyses, audit prep checklists, and evidence collection plans." A gap analysis, in the skill's terms, sets requirements against the current state. The control inventory is not itself among the four named outputs; the skill lists it as a component of the tracking work.